# Troubleshooting: Claude ran a Claude Code skill that was meant to be manual

**Symptom.** A skill's `SKILL.md` was supposed to keep Claude from starting it, yet Claude invoked the skill without being asked.

**Expected behavior.** When the YAML frontmatter, the settings block between `---` markers, contains `disable-model-invocation: true`, Claude does not trigger the skill automatically. The setting suits task skills such as deployments, which you start with `/skill-name`. Three mistakes can keep it from taking effect.

**Cause 1: the field name is misspelled.** Names have to match exactly, hyphens included. Claude Code ignores an unrecognized field and reports no error, so this file has no restriction:

```yaml
---
name: deploy
disable_model_invocation: true
---
```

Replace the underscores with hyphens.

**Cause 2: the opening marker is not on line 1.** If anything comes before the first `---`, Claude Code treats the entire file as skill content, markers and all. The lines that look like settings are then only text. Move the `---` to the file's first line.

**Cause 3: the YAML is invalid.** A syntax error between the markers does not necessarily stop the skill from loading. It can load anyway, without limits such as `disable-model-invocation`. Correct the YAML rather than assuming that a broken skill is an inactive one.

**Corrected frontmatter:**

```yaml
---
name: deploy
description: Deploy the application to production
disable-model-invocation: true
---
```